"I need to know where to look to keep your policy current," the setup script of Anthropic's privacy-legal plugin tells the user. It then asks three things: the save location for finished privacy impact assessments (PIAs), data processing agreement (DPA) reviews and triage results; the location of the published privacy policy; and whether files are named ad hoc or by a pattern like `PIA_FeatureName_YYYY-MM-DD`. In the claude-for-legal repository, this 1-minute step is Part 5 of the cold-start interview, titled "Outputs and policy document location".